Owen coaches a youth football team and had Claude build a carpool planner in a chat on his Max plan. Most of the parents have never used Claude, and he doubts they will register for anything just to see it.

They don't have to. The planner is a chat artifact (a legacy artifact, made in a chat), and Free, Pro, Max, and Ultra plans can publish these. Owen opens it, clicks "Publish," and sends the public link to the parents. Anyone with the link to a published chat artifact can view and use it without a Claude account. A visitor is asked to sign up only for features that use Claude, so parents would meet that request only if the planner includes such a feature and they want to use it.